**`health.check_interval` in self-hosted Claude Managed Agents: that's how often Kubernetes calls the probe, right?**

No, it's a timer for the server's own work. The setting determines how frequently the server checks its inference credential, meaning the credential for the provider that handles model calls, and that check feeds the readiness probe. The matching environment variable is `CMA_HEALTH__CHECK_INTERVAL`.

Left alone, the check runs every `60s`. You can shorten the interval, but not below `5s`. The value is a duration, so write a number with a unit:

```yaml
health:
  check_interval: 15s
```

While the provider rejects the credential, the readiness probe answers `503`, provided that `health.upstream_affects_readiness` still has its default of `true`.